Physical addresses and email addresses are both covered by tool names in one Claude marketplace listing. Three tools name a physical address: `getPhysicalAddress`, `putPhysicalAddress` and `addPhysicalAddress`. Two others name email addresses: `retrieveEmailAddresses` and `addAccountEmailAddress`. These five address tools are part of the Constant Contact app for Claude.